**Q: Hebbia analyzes one document at a time, correct?**

No. Hebbia's Claude Marketplace listing describes a capability called "Research, diligence, and analysis" that works across thousands of documents and sources at once. With it, a team can extract information, analyze it, and run multi-step agents over that whole body of material.

Hebbia, a financial services AI platform whose analysis is powered by Claude, names three uses for the capability: company and market research, deal diligence, and deep analysis. What comes back, in the listing's words, is "a clear, sourced answer."